Hiro built a Claude Code mod that hints at a next step, such as running the linter, as faint text in the prompt box. A teammate who works in VS Code reports never seeing the hint and asks whether the plugin is broken.

Nothing is broken. In the Claude Code VS Code extension's chat panel, the dim suggestion text in the prompt box is reserved for Claude's own suggestions. A mod's `$.prompt.suggest` call there displays nothing and resolves with `isShown: false`.

Hiro can check that value and fall back to another channel. A toast works in the panel, appearing in the stack above the prompt box and cut at 500 characters:

```javascript
$.ui.toast('Try running the linter next')
```